To check which conditions a federation rule evaluates before it mints an OAuth access token for an external OIDC identity, look for `audience`, `condition`, `subject_prefix` and the name-to-string map `claims`. These four fields sit together in the `match` object that the Claude API returns from Update Federation Rule (`POST /v1/organizations/federation_rules/{federation_rule_id}`, beta, called with an `org:admin` OAuth token, never an Admin API key). On well-known shared issuers (GitHub Actions, GitLab, Buildkite, Terraform Cloud, Google), the match must constrain tenant identity, and that requirement is re-checked on every update.

```json
{
  "match": {
    "subject_prefix": "subject_prefix",
    "claims": { "foo": "string" },
    "audience": "audience",
    "condition": "condition"
  }
}
```